Incident response and post-quantum cryptography (PQC) are the last two projects in "Seven security projects for defenders to start now," the December 18, 2026 article by Anthropic Cybersecurity Lead Michael Moore. He suggests tracking incident response by the time from first alert to containment in the team's last real incident or live exercise. PQC is tracked by the share of systems covered by a cryptographic inventory.